Nineteen tools make up the tool list of Zite, a plugin in the Claude marketplace for managing and querying Zite data. Between them they reach databases, tables, fields, records, aggregations and bulk record operations. The full set is:

```
list_databases
get_database
get_table_schema
query_records
count_records
get_record
aggregate_records
create_database
create_table
update_table
delete_table
create_field
update_field
delete_field
create_record
update_record
delete_record
bulk_create_records
bulk_update_records
```